Compliance API enablement is one of two organization-level conditions tied to attaching a customer-managed encryption key (CMEK) on Claude Platform on AWS. The second is Access Transparency, for which Anthropic must have approved your organization. Both belong on the checklist before setup starts. If the Compliance API is off, or the Access Transparency approval hasn't been given, Anthropic can refuse to attach the key to your workspace.